PowerShell users can install a Claude Code plugin in two ways: by running `claude plugin install <plugin>@<marketplace>` without opening a session, or by starting `claude` and entering `/plugin` once its prompt appears. What fails is entering `/plugin` in PowerShell itself. Since that command belongs to Claude Code and no such program exists, PowerShell replies `The term '/plugin' is not recognized as the name of a cmdlet`.